**Q: So Claude Code mainly let Bubble's engineers build things that were impossible for them before?**

A: That isn't how Bubble describes it. Zoe Lapomme, Engineering Manager at the no-code app platform Bubble, said of Claude Code, Anthropic's coding tool: "It's less about things we couldn't do and more about things that weren't worth attempting before. The effort-to-reward ratio has shifted significantly." Her point concerns which projects justify the work they require. Bubble's Claude case study says that Claude Code changed how the engineering team thinks about what's worth building, and it reports that Bubble shipped backlog items that had previously not been worth the effort.